When an entity's on-chain balances and book balances disagree during onboarding into TRES Finance, those differences are reconciliation gaps, and the fourth of eight onboarding steps exists to close them. The gap data is fetched and shown to the user, who gets help resolving each discrepancy. An entity without any gaps passes through this step quickly. In the TRES Finance plugin for Claude Code, the `tres-onboarding` skill calls the step Reconciliation and delegates it to `tres-recon-gaps`.